**Surely mounting a file at session creation and attaching one later use different types? I was going to write two helper methods for our Claude Managed Agents Java client.**

One helper can build the file description for both cases. The Anthropic Java SDK uses `BetaManagedAgentsFileResourceParams`, from `com.anthropic.models.beta.sessions`, each time. Only the way you pass it changes:

```java
var fileResource = BetaManagedAgentsFileResourceParams.builder()
    .fileId(file.id())
    .mountPath("/data.csv")
    .build();

// New session: passed directly
SessionCreateParams.builder().addResource(fileResource);

// Open session: wrapped first
ResourceAddParams.builder().betaManagedAgentsFileResourceParams(fileResource);
```

When creating a session, the object goes directly into `.addResource(...)`, alongside the builder's other settings such as the agent and environment. For a session that is already open, wrap it in `ResourceAddParams` and send the built params with `client.beta().sessions().resources().add(session.id(), ...)`.